Henrik is adding Model Context Protocol (MCP) support to an accounting agent and is looking for the call that downloads a whole folder of instructions, templates and scripts as one archive.

No such call exists in the MCP Skills Extension (SEP-2640, created 2026-04-23, Final status). A skill, a directory with a `SKILL.md` and optional supporting files, is always retrieved as individually addressable resources, and the extension defines no packed or bundled retrieval form.

Each skill entry has a `uri`, the full resource URI of its `SKILL.md`, which Henrik's agent reads with `resources/read`. Supporting files are sibling resources under the same skill path:

```
skill://pdf-processing/SKILL.md
skill://pdf-processing/references/FORMS.md
skill://pdf-processing/templates/invoice.md
```

His agent fetches `SKILL.md` when the skill is loaded and each supporting file when it is read, since hosts MUST NOT retrieve a skill's files ahead of need.